**Is the Cyber Verification Program the only door to Claude Mythos 5.2?**

It's one example. Claude Mythos 5.2 is available only to organizations verified through Anthropic's verification programs, and the Cyber Verification Program is among them. To request access, either apply to the program that covers your use case or contact your account team.

Verification applies to the organization, and it's required on every platform that offers the model. In the meantime, Claude Fable 5.2 (`claude-fable-5-2`) has the same capabilities as Claude Mythos 5.2 and is open to all customers on the Claude API.